A DevOps consultant is compiling an inventory of integrations for a client and needs a count of what the CI connector for Claude can call, plus the entries that do not fall under builds or releases.

The CircleCI connector on the Claude marketplace lists 24 tools in total. Most concern runs, workflows, jobs and deployments. The remaining five are `download_usage_data`, `get_me`, `get_orb`, `get_orb_source` and `validate_config`. Two of them match uses that the listing describes: pulling usage data for cost and consumption analysis, and validating a `.circleci/config.yml` setup. All 24 tools are offered by the CircleCI MCP Server, a remote server hosted by CircleCI that connects Claude to a user's CI/CD pipelines.